get-started is the setup skill in the Agility CMS plugin for Claude. It is used when the user is new to Agility CMS in the current chat, when the user asks to get started or set up, or right after the plugin has been connected. The skill confirms the connected account and helps the user pick an Agility CMS instance.